Having archived several old workspaces, a developer at a podcast transcription service wants her terminal back to ordinary privileges. She did the work with an interactive `org:admin` OAuth token for the Admin API, logged in under an `ant` CLI profile named `admin`.

Cleanup starts with removing the token from the shell. She then reactivates the profile that `ant profile list` marked with `*` before the login, which in her case was called `dev`:

```bash
unset ANTHROPIC_AUTH_TOKEN
ant profile activate dev
```

If no profile was marked, or `admin` itself was, she activates another profile. With no other profile available, she logs out instead, knowing that this removes every profile and credential:

```bash
env -u ANTHROPIC_BASE_URL ant auth logout --all
```

Finally, if she had unset `ANTHROPIC_BASE_URL` for the session, she sets it again or closes the shell.